An IT administrator at a design agency, Hana, uses an identity provider (IdP) that serves many organizations at once. She worries that one wrong checkbox in the app registration could let people from other companies sign in to her Claude apps gateway.

The optional `allowed_email_domains` field in the `oidc` block of `gateway.yaml` is meant for this case, as defense-in-depth against multi-tenant IdP misconfiguration. The gateway rejects any id_token, the signed identity token that the IdP returns at sign-in, whose email is not in one of the listed domains. The comparison is case-insensitive.

```yaml
oidc:
  allowed_email_domains: [example.com]
```

A separate check runs whether or not she sets this field: an id_token whose `email_verified` claim is explicitly `false` is rejected. A colleague with an address in a listed domain can therefore still be turned away for that reason.